**`ANTHROPIC_IDENTITY_TOKEN`: three conditions for a usable JWT**

`ANTHROPIC_IDENTITY_TOKEN` is the variable through which the setup component for MCP tunnels (a Claude Platform research preview) receives an OIDC JWT from the host's identity provider. It applies to programmatic access, which relies on Workload Identity Federation. Three things need to be in order: the issuer is registered, the federation rule has its subject set, and the audience requested at minting time matches the audience on the rule. Check the rule's audience first, then ask the provider for that value when minting.